**Need a federation rule scoped `workspace:manage_tunnels`. API or Console?**

Use the Claude Console. Through the Admin API, OAuth-authenticated callers may create or modify a Workload Identity Federation (WIF) rule only when its `oauth_scope` is `workspace:developer` or `workspace:inference`. Every other scope, including `workspace:manage_tunnels` and `org:admin`, is set up and later edited in the Console. An Admin API key is no workaround, because the WIF endpoints don't accept one.

Should you also need an `org:admin` rule, it has an extra requirement: its target must be a service account whose `organization_role` is `admin`. A service account with the `developer` role cannot be the target of such a rule.